Mateo, a backend contractor, is chasing an intermittent failure in a client's research chatbot and plans to add extra log lines and ship them to a log store. He wants to know what the app writes today and what his additions should include.

The server log of the Chat SDK × Claude Managed Agents quickstart carries event types, tool names and session IDs. It never carries message content. The quickstart's production notes advise keeping it that way when adding logging, and giving the log sink, the place where logs are collected, a retention policy.

So Mateo's new lines should leave message text out. The existing fields are useful for debugging: when a run ends with `Research run stopped early (retries_exhausted)`, the `session.error` lines in the server log say which errors the model or sandbox hit.